A payroll helper uses Claude Sonnet 5.5 at `medium` effort with structured outputs, which make the response text schema-matching JSON, to work out overtime. Now and then a request runs long and ends with `stop_reason: "max_tokens"`. The developer's code accepts any result that parses.

That check is too loose. With structured outputs at `low` and `medium` effort, Claude Sonnet 5.5 occasionally goes on thinking until it hits `max_tokens`. From `high` effort upward this is very rare.

His code should look at `stop_reason` first. Any response ending in `"max_tokens"` counts as a failure and gets retried, even when the text is valid JSON.

The limit needs care in both directions. Thinking counts toward `max_tokens`, so the value must leave room for the thinking plus the JSON. It should also stay within what he is prepared to spend on a single attempt.